For `POST /v1/files`, a proxy in front of a self-hosted Claude Managed Agents server needs two generous limits. Its maximum body size must admit 500 MB, and its maximum request time must admit 50 minutes. This request is how clients upload an image or a document through the Files API, which is in preview on self-hosted servers and stays off until the operator provides a file store. Uploads can be both large and slow, so meeting one limit doesn't replace meeting the other. The same route also needs buffering turned off and an idle timeout longer than 10 minutes.